**New to this: does the PHP LSP plugin need anything else on my machine, or is adding the plugin enough?**

Adding the plugin is not enough by itself. PHP LSP, a Claude Code plugin from the Claude marketplace, depends on Intelephense, the PHP language server that it integrates, and Intelephense must be installed globally. The required command uses npm:

```
npm install -g intelephense
```

With Intelephense installed globally and the plugin added, the listing says that Claude automatically gains enhanced PHP intelligence, and you can keep working with your PHP files as you normally do.